`evaluation.evaluated_permission.type` is the nested verdict on a Claude Managed Agents tool-use event whose `evaluation.type` is `auto`, the policy under which the server evaluates each call. On that form, the nested value always equals the event's top-level `evaluated_permission`, the outcome of the permission check. In these fields, both read `allow`:

```json
{
  "evaluated_permission": "allow",
  "evaluation": { "type": "auto", "evaluated_permission": { "type": "allow" } }
}
```